**Agent is `active`, but its workflow hasn't moved**

Seeing `status.type` return to `active` doesn't mean everything picked up where it stopped. On a self-hosted Claude Managed Agents server, the unpause request doesn't restart workflow runs that were paused along with the agent, and those runs keep using up their time limits while they sit. Message the session that owns the run and ask the agent to resume it.